**Q: I already call Claude's Messages API on Bedrock from Paris. Can I assume Managed Agents runs there as well?**

Don't assume so, because Paris (`eu-west-3`) isn't on the list. Claude Managed Agents on Amazon Bedrock has its own region list, with 14 AWS regions:

- Asia Pacific: `ap-northeast-1`, `ap-northeast-2`, `ap-south-1`, `ap-southeast-1`, `ap-southeast-2`
- Europe: `eu-central-1`, `eu-north-1`, `eu-west-1`, `eu-west-2`
- Americas: `ca-central-1`, `sa-east-1`, `us-east-1`, `us-east-2`, `us-west-2`

That is fewer than the 27 regions where the Messages API of Claude in Amazon Bedrock is available. In Europe, your options for Managed Agents are Frankfurt, Stockholm, Ireland and London.